**Being asked before a token goes to the code host**

Whether Claude Code checks with you before sending a code host token or password depends on the destination. A self-hosted server, such as your company's own, gets the sign-in only after you've been asked. The public endpoints get it without that question: gitlab.com for GitLab, api.bitbucket.org for Bitbucket, and dev.azure.com for Azure DevOps. These are the places your credential can go when you run the pull request commands `/ship` and `/steward` on those hosts.